Mei, a freelance translator, sees her Claude usage move on a day when she hardly touched the panel on her home screen. She also noticed that one link asked before opening and another didn't. Both fit how custom widgets work in Claude for Android (beta, on Pro, Max, and Ultra).

Claude can run safety checks on what a widget sends out, including between taps, and these checks count toward usage limits. For links, the Claude app usually displays the address and asks before opening it, while a link to a site she allowed can open right away.

One more party has access. Her home screen app displays the widget, so it can read what the widget shows and press its buttons.